**Q: A teammate says our Claude Fable 5.1 coding agent gives worse answers because it calls tools one at a time. Is that right?**

No. If Claude Fable 5.1 spreads independent tool calls over several turns when it could have sent them together, the quality of the answer stays the same. What you lose is efficiency. Every additional turn consumes tokens, adds another round trip to the Claude API, and lengthens the wall-clock time of the task.

So treat it as a cost and latency matter. It shows up in coding and computer-use loops, where the next calls are implied by the task and not explicitly requested. If the extra turns bother you, a one-sentence nudge at the end of the current request, asking for all independent items in one response, addresses it.